`export_destination` is a field of the Compliance API's `claude_file_exported` activity that says where an exported file went. It takes one of four values: "connector", "device", "google_drive" or "unspecified". Alongside it, `claude_chat_id` (such as "claude_chat_01HX...") names the conversation when the export originated in a chat. `claude_file_id` is present only when the file has a stored file record; a file that exists only inside a session has no file ID.